**Designing a portable definition for Claude's web fetch tool**

A library that wraps Claude's web fetch tool, which retrieves webpages and PDFs, may have to run on several platforms. The widest common ground is the Messages API. It supports the tool with all models on the Claude API, Claude Platform on AWS, Claude Models on Google Cloud (Anthropic managed), and both kinds of Microsoft Foundry deployment. Managed Agents covers less: for Foundry, neither the Azure-hosted nor the Anthropic-hosted option lists it for web fetch.

Version is the second constraint. On Foundry, hosting settles the matter. Deployments hosted on Anthropic take every version, whereas those hosted on Azure take `web_fetch_20250910` and nothing newer. The definition that an Azure-hosted deployment accepts is therefore the basic one:

```json
{"type": "web_fetch_20250910", "name": "web_fetch"}
```

A library feature that relies on cache bypass, response inclusion or dynamic filtering (Claude using code to cut fetched content before it enters the context window) should state that Foundry users need Anthropic hosting.

Switching dynamic filtering off is a different operation from choosing the basic version. A newer version can stay in place with filtering disabled through `allowed_callers`, set on the tool definition to the array `["direct"]`:

```json
{
  "type": "web_fetch_20260309",
  "name": "web_fetch",
  "allowed_callers": ["direct"]
}
```

This second definition still names `web_fetch_20260309` as its type, so it remains outside what an Azure-hosted Foundry deployment supports.